# Troubleshooting developer-defined tools in the Claude API

## The agent ignores a tool or calls the wrong one

Look at the tool's `description` first, since that text is what Claude reads when deciding whether to call it. Vague wording is the number one reason agents misfire or leave available tools unused. Descriptions such as "Get today's current weather for a city." and "Get the weather forecast for the next few days for a city." are specific enough to separate two similar tools. With those two, `claude-sonnet-5` maps a question about today and the coming days onto `get_weather` and `get_forecast`.

## The response names a tool, but nothing ran

This is expected. Claude only requests the call, and your code has to execute the function and hand the output back before Claude can continue. The request shows up as `stop_reason: "tool_use"`, together with a `tool_use` content block holding the tool's name and its input. Treat that stop reason as the cue to run your function.

## It is unclear how to hand the output back

Results go in a message with the `user` role, inside a `tool_result` block. Its `tool_use_id` is the id of the `tool_use` block being answered, and its `content` is the output. In TypeScript, where `block` is the `tool_use` block and `runTool` is your own function that runs a tool by name:

```typescript
{ type: "tool_result", tool_use_id: block.id, content: runTool(block.name, block.input) }
```

## The number of calls per turn changes between runs

Claude picks the tools and their order. In the weather case, `claude-sonnet-5` sometimes asks for both tools in a single turn and sometimes for one after the other. Build a `tool_result` for every `tool_use` block in the response, and keep looping while the stop reason is `tool_use`.